`onStartCaptionsRequestReceived` and `onStartCaptionsRequestApproved` are callbacks of `IClosedCaptionControllerEvent` in the Zoom Meeting SDK for Windows that deal with requests for captions. The partner-built Zoom plugin's captions guide says the first is called when someone requests to start captions, and it receives an `ICCRequestHandler*`. The second takes no parameters and is called when a caption request is approved.

```cpp
virtual void onStartCaptionsRequestReceived(
    ZOOMSDK::ICCRequestHandler* handler
) override;
virtual void onStartCaptionsRequestApproved() override;
```